**Can I drop Anthropic's Claude Fable 5.2 coding costs straight into my forecast as billed amounts?**

Label them as estimates. For its SWE-bench Pro runs, Anthropic prices usage the way a customer is metered: a request's prior prompt counts as a cache read, and its new tokens count as a 5-minute cache write. For Claude Fable 5.2, that method was applied to the token totals of each whole attempt and not to each request separately, which is why the resulting costs are estimates.

The sample is thin as well. The Claude Fable 5.2 figures come from one run at `low` effort and one at `high`, the model's default on the Messages API. A forecast should be confirmed against your own tasks.